Writing `output.txt` from a Claude Managed Agents session file involves no conversion step in PHP: the downloaded value goes straight into `file_put_contents('output.txt', $content)`. To obtain `$content`, the code picks an ID from the session's file listing and passes it by position. The method receiving that ID is `download()` on `$client->beta->files`, the beta files client of the Claude PHP SDK.

```php
$files = $client->beta->files->list(
    scopeID: $session->id,
    betas: ['managed-agents-2026-04-01'],
);
$fileID = $files->data[0]->id;

$content = $client->beta->files->download($fileID);
file_put_contents('output.txt', $content);
```